Most turns in Diego's spreadsheet helper are quick lookups, but occasionally a user asks for a full audit of a budget. He wants to adjust how hard Claude works for that turn from inside the conversation.

In the beta Messages API, a `role: "system"` message can carry its own `output_config`, whose fields apply per turn. `effort` is such a field:

```json
[
  {"role": "user", "content": "Audit this budget."},
  {"role": "system", "output_config": {"effort": "high"}}
]
```

Two limits apply. The `format` setting remains top-level only, so it does not belong in this per-message object. And an empty `{}` is accepted only on a message that carries content: a system message with neither content nor `output_config` fields is rejected. Diego therefore skips the system message entirely on turns where he has nothing to set.